Some code has to run before a boundary such as authentication. A credential must be parsed before identity can be checked, and a hello must be parsed before a session can be negotiated. Other code is reachable that early only because of how dispatch is structured, a guard that is absent or late, or an accident of ordering, though its function does not need it. The Claude Security plugin's attack-surface-analysis skill, in its early reachability audit, names the first kind intended-early and the second unintended-early.